**Is there a surcharge for having Anthropic hold my conversation in a message thread? And where can I use the feature?**

There's no surcharge. Message threads, which keep a conversation on the server for a short time so that later Messages API requests carry only the new messages, do not change pricing. They don't change rate limits either. What you gain is smaller requests and a lower, steadier time to first token as the conversation grows.

Threads are in beta, need the `message-threads-2026-08-12` header, and are available on four platforms: the Claude API, Claude Platform on AWS, Claude Models on Google Cloud (Anthropic managed), and Claude in Microsoft Foundry.